# Questions teams ask before sharing a vault in Claude Managed Agents

Claude Managed Agents (beta) keeps the secrets that agents use in vaults, its credential store. When several developers work in one API workspace, the same questions tend to come up.

**Who can use a vault that I created?**
Vaults are scoped to the workspace. Anyone who holds the developer role or a higher role in that API workspace can create vaults, read them and attach them to sessions.

**Can a teammate read my API key back out?**
No. Secrets are write-only, so a read returns metadata about a credential and never the secret itself.

**If the key can't be read, do its permissions still matter?**
Yes. A teammate can attach the vault without seeing the secret, and the agent in that session can then do anything the key allows. Should the agent behave unexpectedly, a key with more permissions than the task needs widens the blast radius, meaning the range of things that can be affected. Issue the key with the minimum permissions the job requires.

**How many credentials fit in one vault?**
Twenty at most. The cap applies to every credential type, MCP credentials and environment-variable credentials alike.

**A session is already running without the vault it needs. Can I add the vault now?**
You can't do it through an update. A session receives its vaults through the `vault_ids` field, which is accepted when the session is created. On session update the SDK docstring describes the field as "Not yet supported; requests setting this field are rejected". Work out which vaults the job needs first, and pass them in `vault_ids` in the create request.